A controller who matches payment emails to accounting records by hand asks what back-office work other companies have given to AI agents. Anthropic's August 2026 customer story on ABC Legal, a legal document delivery company that uses Claude Managed Agents, lists examples from finance and marketing. An AR-remittance agent parses a remittance email, builds the NetSuite payment-application file, posts it to Slack for one-click approval, and then imports it. A daily finance agent renders a capitalize-or-expense verdict on each engineering ticket. ABC Legal's marketing team runs a Google Ads analyst agent that posts a weekly recommendation for the channel lead. In the remittance flow, the approval in Slack comes before the import.